**Word-by-word movement and deletion in the Claude Code prompt: which keys? On my Mac the Option combos do nothing useful.**

Claude Code has three `Alt` shortcuts for this:

- `Alt+B` moves the cursor back one word.
- `Alt+F` moves the cursor to the end of the current word.
- `Alt+D` deletes to the end of the current word and stores the deleted text for pasting with `Ctrl+Y`.

If the cursor sits between words, `Alt+F` and `Alt+D` reach to the end of the next word instead.

The likely cause of your Mac problem is a terminal setting. On macOS, all three shortcuts require the Option key to be configured as Meta in your terminal.